**"Which territory sold the most?" answered in code**

Asked for the best-selling region, Claude Sonnet 5.6 could produce Python like the following. Each pass awaits your tool as though it were a function, handing it a dict with the `sql` input, and turns the JSON string result into rows with `json.loads`. Totals collect in `results`, and the output names just the top region and its revenue.

```python
regions = ["West", "East", "Central", "North", "South"]
results = {}
for region in regions:
    rows = json.loads(await query_database({"sql": f"<sql for {region}>"}))
    results[region] = sum(row["revenue"] for row in rows)

top_region = max(results.items(), key=lambda item: item[1])
print(f"Top region: {top_region[0]} with ${top_region[1]:,} in revenue")
```

Scripts of this kind run on the Claude API under code execution version `code_execution_20260120` or later, through programmatic tool calling.